**Q: Finance wants to see our Anthropic spend for a month, split by things like model or product. Is there an API call for that, and does it only count people who have seats?**

Use the Claude API's Get Cost By Dimension endpoint, `GET /v1/organizations/analytics/cost`, which is in beta. It returns your organization's cost in USD across a date range and breaks it out by the dimensions you list in `group_by[]`, such as `model` or `product`.

It is not limited to seat holders. The report includes all cost, whether or not that cost can be attributed to a seat user.

```
GET /v1/organizations/analytics/cost?starting_at=2026-03-01T00:00:00Z&ending_at=2026-04-01T00:00:00Z&group_by[]=model
```